A medical biller with fifteen years at a family practice can recite the codes for her most common diagnoses. She wonders why an assistant coding her visit notes should spend time checking the ones everybody knows.

Step 3 of the `icd10-cm-skill`, part of the Claude for Healthcare plugin in Anthropic's `anthropics/healthcare` GitHub repository, addresses this directly. The skill turns clinical notes into billable ICD-10-CM diagnosis codes, and it tells Claude to look up every diagnosis with the tools of the plugin's bundled ICD-10 Codes connector, "including diagnoses you're sure you know."

The reason given is that code sets change every October, so Claude's memory of common codes can be stale. According to the skill, the connector has the current set, and Claude is to trust it over recall. Being sure of a code exempts no diagnosis from lookup.